**Q: Cloudflare and Claude monitoring: do we need to roll out an agent?**

No, Cloudflare's integration is agentless. It is a CASB (cloud access security broker) integration built on the Claude Compliance API, the interface that lets security platforms monitor Claude activity. It gives security teams visibility into posture, data, and compliance risks across their organization's use of Claude. The Compliance API is available to Claude Enterprise plans and Claude Platform customers. For Claude Enterprise, the Primary Owner enables it from Organization settings > API, and a key is created on the same page with "+Create key" under Keys. After that, follow the Cloudflare setup guide. Claude Platform customers contact their Anthropic sales team.